The confluence-api skill is part of the confluence plugin in Anthropic's claude-tag-plugins GitHub repository, a collection in which each SaaS service gets its own plugin for the @claude agent. Its file `references/api.md` is an endpoint reference for the Confluence Cloud REST API. The topics it documents include pages, body formats, spaces, blog posts, comments, attachments, labels, versions and content properties. It goes on to CQL search, content conversion, storage format macros, users and groups, and space permissions.